Checking once a minute is a workable way for a Go program to wait on a Claude Message Batches API job, since most batches finish within 1 hour and the maximum is 24 hours. Each pass fetches the batch, prints how many requests are processing, and pauses.

```go
for {
    batch, err = client.Messages.Batches.Get(ctx, batch.ID, anthropic.MessageBatchGetParams{})
    if err != nil {
        log.Fatal(err)
    }
    if batch.ProcessingStatus == anthropic.MessageBatchProcessingStatusEnded {
        break
    }
    fmt.Println("still running:", batch.RequestCounts.Processing)
    time.Sleep(60 * time.Second)
}
```

The exit condition in the Go SDK is the status `anthropic.MessageBatchProcessingStatusEnded`.